If you need to know where Claude Platform transcodes an image or executes code for your workspace, the request's `inference_geo` value will not tell you, because that parameter covers model inference only. These jobs count as endpoint processing, and their location is governed together with the location of at-rest storage. Both fall under workspace geo, a workspace-level setting configured in the Claude Console.